Mateo, an analyst at a logistics firm, has been asked for a one-of-a-kind graphic that fills the whole page and draws on the numbers in Pigment. He has started coding it himself, and it isn't displaying the way he intended.

What he is making is a Pigment Frame: a full-page, custom-coded visualisation that reads Pigment data, written with JavaScript, canvas or inline SVG. The Pigment plugin for Claude, found in the Claude marketplace, includes a skill dedicated to these, named building-pigment-frames.

The skill is meant to be used whenever someone is building, updating or troubleshooting a Frame. That covers Mateo's display problem today, which is troubleshooting. It also applies later, when he revises this graphic or starts a new one.